Lena supports a travel agency's booking assistant and wants a replayable timeline for each job. She assumed that the live feed showed only the agent's side, so she began keeping a separate table of what staff typed and approved.

The beta Stream Events endpoint for Managed Agents sessions in the Claude API, `GET /v1/sessions/{session_id}/events/stream`, includes user-side events as well:

- `BetaManagedAgentsUserMessageEvent` is a user message in the session conversation.
- `BetaManagedAgentsUserInterruptEvent` is an interrupt, which pauses agent execution and returns control to the user.
- `user.tool_confirmation` approves or denies a pending tool execution.
- `user.custom_tool_result` is sent by the client and provides the result of a custom tool execution.

By handling these four alongside the agent's events, Lena can build a timeline that shows both sides of the session from one stream.